A food truck's ordering assistant changes its menu daily. The owner, who also wrote the app, wonders whether Claude must somehow learn each new menu, or whether telling it each morning is enough.

The menu belongs in the context window. On the Claude API, the context window is all the text a model can reference while generating a response, a "working memory" that is separate from the large corpus of data the model was trained on. Today's menu becomes available to Claude when the request includes it, for instance in the system prompt or in `messages`.

The response itself is part of that window, so the menu, the conversation with the customer and the reply being written all share the same space, up to 1M tokens depending on the model. The owner should include the current menu in each request and leave room for the answer.